**Zoom error 4709 with a URL that looks right**

*4709. Callback URL looks correct. Why?*

Error 4709 is "Redirect URI mismatch", which the Zoom plugin's zoom-oauth skill calls the number-one Zoom OAuth error. The redirect URI is the callback address used in the authorization flow, and it has to match exactly, so a URL that looks close enough still fails. The skill singles out three differences that count:

- Trailing slash: `/callback` ≠ `/callback/`
- Protocol: `http://` ≠ `https://`
- Port: `:3000` ≠ `:3001`

Compare the values character by character with those three spots in mind. A stray slash at the end, or a local server that moved from port 3000 to 3001, is enough to cause the mismatch.